# Design note: narrow or full approval for Claude's Microsoft 365 connector

Claude can use a Microsoft 365 connector tool once the tenant, the organization in Microsoft Entra, has approved the Microsoft permission behind that tool. Approval is separate from the limits in Claude: Team and Enterprise organizations can also limit or block each tool there, and without a limit members choose how Claude uses it, except where Anthropic limits or blocks it. When permissions are missing, there are two ways to approve them, and they differ in scope.

**Narrow approval.** An Owner on a Team or Enterprise plan runs **Test permissions** from the connector's details in Claude, which leads to approving only the permissions the organization's tools need. After choosing which tools to keep, a Microsoft administrator selects **Continue to Microsoft Entra** and accepts. Someone without that role selects **Copy link** and forwards the copied message to their Microsoft administrator. Either action saves the tool limits set along the way. Claude may need a few minutes to show the approval, and another **Test permissions** run confirms it.

**Full approval.** A Global Administrator approves every permission the connector requests, and that list includes the ones that let Claude change content. One route is opening the admin consent link for the **M365 MCP Server for Claude** app, with the tenant's Directory (tenant) ID in place of `YOUR_TENANT_ID`, and accepting:

```text
https://login.microsoftonline.com/YOUR_TENANT_ID/adminconsent?client_id=07c030f6-5743-41b7-ba00-0a6e85f37c17
```

The other is **Grant admin consent** on the app's **Permissions** page in the Entra admin center, which approves an identical list.

**A limit of the Entra page.** It displays the permissions the tenant has already approved. A missing permission doesn't appear there, so the page can't show what still needs approval.